Site Ranking is a service of the Medidata connector in Claude that helps predict which clinical trial sites align with a team's enrollment goals. It is meant for use during protocol or study planning. Access is restricted: only subscribed customers of Medidata's Intelligent Trials/Study Feasibility application can use it, and their subscription access must match any queries they make. Being a Medidata platform user is enough for the connector's Platform Help service, but not for Site Ranking.